**Expired key or wrong kind of key: which status do I get?**

*I manage our credentials and want to know what each mistake looks like on the Claude Compliance API.*

An expired key gives 401 Unauthorized, as does a key that is deactivated or not recognized. The remedy is to re-enable or replace it and then resend. The wrong key type gives 403 Forbidden, and so does a key that lacks a required scope. There you switch to the right key type or create a key that carries the missing scope.

Retrying either response unchanged is not the fix. Note one more possibility for 403: when it comes from a project or file delete, the delete may have been refused by organization settings.